**Q: We switched off update checks for the Claude Science desktop app through our deployed config. What are members supposed to do if Anthropic starts requiring a newer version?**

A: Tell them to update from inside Claude Science. This setting in config.toml turns off only the background check:

```toml
[update]
auto_update = false
```

Members can still check for and install an update in the app. When Anthropic raises the minimum supported version, Claude doesn't reply to a member below it until they update. On a Mac where Claude Science opens in its own window, the key requires version 0.1.69 or later.

Your device management tool can push only copies you already have, since the app is no longer offered for download. Access ended December 16, 2026 (January 8, 2027 for Enterprise), and Claude Science is now in Claude.